**In the Zoom plugin's React sample, the "Recording" badge is just for the host, isn't it?**

No, it appears regardless of whether the user is host. The `RecordingControls` example in the Zoom plugin's Video SDK for Web recording guide renders the indicator whenever the status is `RecordingStatus.Recording` or `RecordingStatus.Paused`, and that condition never checks the `isHost` prop. The label reads "Recording" or "Recording Paused". The guide advises showing such an indicator so that participants know they are being recorded.

```typescript
const isRecording = status === RecordingStatus.Recording;
const isPaused = status === RecordingStatus.Paused;

// in the returned JSX
{(isRecording || isPaused) && (
  <div className={`recording-indicator ${isPaused ? 'paused' : ''}`}>
    <span className="recording-dot" />
    {isPaused ? 'Recording Paused' : 'Recording'}
  </div>
)}
```